Async tool output, meaning what a slow tool returns when its call was left open on the Claude Messages API, calls for safe handling in two situations. One is a tool returning text from outside the developer's control. The other, where care matters most, is a tool taking a risky step such as a deploy or a payment. Anthropic advises reading its guidance on handling async tool output safely before building with async tools, a stable feature on select models including Claude Opus 5.6.